**Q: I'm new to HR and trying out the worker-classification skill in the employment-legal plugin. It asked whether the work is "core" or "peripheral," and I think that means how central the job is to what our company does. Have I got that right?**

Yes. The question is whether the work is part of the company's core business or peripheral to it. Anthropic's skill gives two illustrations: a software engineer at a software company is core, while an IT contractor at a law firm is more peripheral.

That question sits with three others about the nature of the work. The intake also asks what the person will actually do day-to-day, whether the engagement is a defined project with a clear end or ongoing indefinite work, and how specialized the skill is, including whether the person has expertise the team lacks.